Requirements and design documentation can be structured so that human teammates and Claude sessions alike are able to act on it. The method Anthropic presents for producing such documentation is iterative dialogue with Claude, building it up through repeated exchanges. This approach is one of four things viewers are told they will learn in the on-demand webinar "Claude Code for Data Engineering".